On her MacBook, a researcher wrote a script for Claude Code to run when a turn ends. It writes directly to `/dev/tty` to retitle the window. The script works when she launches it by hand and fails when Claude Code launches it.

This follows from how command hooks, the shell commands Claude Code runs automatically at set points, are started. On macOS and Linux they run in their own session without a controlling terminal. Neither the hook process nor any child process it spawns can open `/dev/tty` or send escape sequences directly to the Claude Code interface, so handing the job to a helper program doesn't get around it.

The supported route is to return a field from the hook. For a window title, a desktop notification or the bell, she returns `terminalSequence`. For a message to the user, she returns `systemMessage`, which some events discard or deliver elsewhere.